**Cisco/Polycom Rooms scopes in Zoom CRC**

Cisco/Polycom Rooms is the Conference Room Connector (CRC) endpoint group for managed rooms in Zoom. Its granular OAuth scopes, as given in the Zoom plugin's reference, use the resource `room` for a single room and `list_rooms` for the list endpoint, and each one ends in `:admin` or `:master`:

```
crc:read:room         (get)
crc:read:list_rooms   (list)
crc:write:room        (create)
crc:update:room       (update)
crc:delete:room       (delete)
```